Thinking blocks from Claude Opus 5.6 and Claude Sonnet 5.6 come with three limits on the Claude API. First, they don't carry to models released earlier. Second, they work only in the account that produced them or in an account linked to that one. Third, the history-editing check, which concerns conversations whose earlier turns were edited before the thinking blocks are sent back, is enforced for every account on both models.